**Designing a table that logs citations from RAG answers**

Seven columns are enough to record every citation that the Claude Messages API returns for a `search_result` block, which is retrieved text you sent with citations enabled. Three hold integers: `search_result_index`, `start_block_index` and `end_block_index`. Two hold strings tied to your data: `source` and `cited_text`. One holds a string or null: `title`. The last, `type`, contains the same constant in every row, because search result citations are always labeled `"search_result_location"`.